`test_hooks_latched` is an attribute on both EDR (endpoint detection and response) install events that Claude Desktop sends to an OpenTelemetry collector, and its value should be `false`. If it is `true` on a `lam_vm_edr_extension_install_completed` event from a released build of Claude Desktop, treat that install as unconfirmed and check how the app was started.